**Picking up after a new session or a compaction**

A new session resets an agent's context, and so does compaction, which replaces the transcript with a summary. Critical details can also get lost over dozens of tool calls. An agent can get past these points by having saved notes to storage outside the context window as it worked, then reading them back to resume. This technique is structured note-taking, or memory, and the Claude API's first-party implementation is the memory tool.